Freelance app builder Amara has finished studying the server side of MCP, the Model Context Protocol. Her next contract concerns the client side, and she is unsure where resources and prompts are taught, since she has not come across them in the server lessons.

Both topics appear in the third part of the Claude Academy course "Introduction to Model Context Protocol". The part is named "Connecting with MCP clients" and holds five lessons, more than any other part of the course. Their order is:

1. "Implementing a client"
2. "Defining resources"
3. "Accessing resources"
4. "Defining prompts"
5. "Prompts in the client"

Amara starts with "Implementing a client", takes the two lessons on resources, and finishes with the two lessons on prompts. "Prompts in the client" closes this part of the course.